**Q: My Python agent built on the Claude Agent SDK dumps big objects to the terminal. How do I show only what Claude is saying, which tool it's using, and how it ended?**

Check each message's type as it comes out of `query`. For an `AssistantMessage`, walk through `message.content`: a block with a `text` attribute is Claude's reasoning, and a block with a `name` attribute is the tool being called. For a `ResultMessage`, `message.subtype` gives the final result.

```python
import asyncio
from claude_agent_sdk import query, ClaudeAgentOptions, AssistantMessage, ResultMessage


async def main():
    async for message in query(
        prompt="Review utils.py for bugs that would cause crashes. Fix any issues you find.",
        options=ClaudeAgentOptions(
            allowed_tools=["Read", "Glob"],
            permission_mode="acceptEdits",
        ),
    ):
        if isinstance(message, AssistantMessage):
            for block in message.content:
                if hasattr(block, "text"):
                    print(block.text)
                elif hasattr(block, "name"):
                    print(f"Tool: {block.name}")
        elif isinstance(message, ResultMessage):
            print(f"Done: {message.subtype}")


asyncio.run(main())
```